An agent built on the Claude API can accumulate a large catalog of tools while each request touches only a handful. Sending all of those tool schemas at the start fills the context with definitions that go unused. The alternative is to let Claude look through the catalog itself and pull in only what the current request calls for. The feature that provides this behavior is tool search.